Time and momentum drained away between diagnosing a bug and resolving it. A developer holding a root cause and a suggested fix still needed to switch into the codebase, work out the implementation, write it and open a pull request. Sentry engineering leader Indragie Karunaratne observed that telling developers what is wrong with their code isn't enough, because "they want you to fix it too." Closing this gap is why Sentry took its AI debugging agent, Seer, beyond diagnosis and into automated fixing.